**Q: I found a skill called gap-surfacer in the regulatory-legal plugin. I assume I type a slash command to run it like the others?**

No, gap-surfacer isn't run directly. In the Regulatory Counsel Plugin (`regulatory-legal`) of Anthropic's claude-for-legal GitHub repository, its front matter includes this setting:

```yaml
name: gap-surfacer
user-invocable: false
```

It is a reference skill, the shared gap- and comment-tracker framework behind two commands you do use, `/regulatory-legal:gaps` and `/regulatory-legal:comments`. The gaps skill and the comments skill each load gap-surfacer before doing substantive work, so its rules on tracking policy gaps and notifying their owners come into play when you run either command.